Searching a Java codebase for `blocked_domains` turns up nothing, although the developer knows the library's book-recommendation agent blocks a few sites. A sibling service in Go gives the same empty result. The settings are there under other spellings, because the SDKs for Claude Managed Agents (beta header `managed-agents-2026-04-01`) name the web tool fields differently by language:

| Python | Java, PHP | C#, Go |
| --- | --- | --- |
| `allowed_domains` | `allowedDomains` | `AllowedDomains` |
| `blocked_domains` | `blockedDomains` | `BlockedDomains` |
| `allowed_hosts` | `allowedHosts` | `AllowedHosts` |
| `user_location` | `userLocation` | `UserLocation` |
| `max_content_tokens` | `maxContentTokens` | `MaxContentTokens` |
| `configs` | `configs` | `Configs` |

Java and PHP drop the underscores and capitalize each later word; C# and Go capitalize the first letter as well. The developer should search for `blockedDomains` in the Java project and `BlockedDomains` in the Go one. Note that `allowed_hosts` belongs to the cloud environment, whereas the domain lists sit on the agent toolset's `web_search` and `web_fetch` entries.